**Can I tell which model and `max_tokens` a flagged request used?**

Yes, from `details` in a Safety Cases API (beta) message read. It names the `message_id` and `model`, and `details.content` holds the stored `request` and `response`. A trimmed example:

```json
"details": {
  "type": "message",
  "message_id": "msg_01XFDUDYJgAACzvnptvVoYEL",
  "model": "claude-opus-5-6",
  "content": {
    "type": "create_message",
    "request": {
      "model": "claude-opus-5-6",
      "max_tokens": 1024,
      "messages": [{ "role": "user", "content": "Hello, Claude" }]
    },
    "response": null
  }
}
```

Here the request went to `claude-opus-5-6` with `max_tokens` of 1024, and the prompt is in `messages`. The `null` response means that no response was stored, so check for it before you read fields inside `response`. The stored content is also not an exact copy of the original exchange.